**How do I put `cache_control` on the browser toolset's tool entry? Python SDK.**

Use the `tool_configs` option. In the Anthropic Python SDK, the browser toolset (`browser_toolset_20260801`) goes to the API as one entry in `tools[]`, and `tool_configs` holds the other fields you want on that entry. With `MyBrowser` as your driver class:

```py
browser = MyBrowser(backend, tool_configs={"cache_control": {"type": "ephemeral"}})
```

When `tool_configs` is left out, no such extra fields are sent. Don't confuse it with the similarly named `configs` option, which turns individual member tools such as `read_network` on or off. To change `tool_configs` later, build a new toolset and a new runner.